`https://gateway.example.com` has the shape Claude Tag expects: HTTPS, a domain name with two or more labels, and nothing after the host. Adding a port, a path or a final slash makes the value invalid, as does a single-label name. These are the format rules for the gateway address entered in the **Connect a gateway** dialog on the **Federated agent access** page, and they are stricter than the rules for a token endpoint, which may include a path.